Some records fail to match when Morgan Stanley closes its books at the end of each month, and someone has to find out why by following the information through several systems. In finance, a difference of this kind is called a "break." At Morgan Stanley the staff who do this tracing are known as controllers, and the firm worked with Anthropic on an AI agent to help them investigate, as Anthropic reported on December 18, 2026.